`pause_turn` responses, which the Claude API returns when its server-side tool loop reaches the iteration limit, must all stay in the `messages` array. A tool call made in one paused response may have its result delivered at the start of a later response. When the earlier response has been dropped, that result has no matching tool call in the conversation, and the API rejects the request with a 400 error.